A designer and a product manager who want to refine one prototype together don't have to take turns in Claude Design. As long as both have "Can edit" access, they can work on the canvas at the same time and watch each other's changes appear live. View and comment access don't permit changing the design, so working together this way requires the edit level, which is granted with Share.